**Q: Senior engineer here. I assumed a Claude Cookbook submission should be production-grade, with thorough error handling throughout. Is that the bar?**

No. The cookbook-audit skill in anthropics/claude-cookbooks, which guides reviews of these notebooks, states that Anthropic Cookbooks are not production-ready code. They showcase use cases and capabilities rather than production patterns, so excessive error handling is not required. The skill also rules out the opposite extreme: cookbooks are not simple tips and tricks. They don't teach "hacks" that only work for the current model generation, and they don't over-promise and under-deliver. A submission should therefore demonstrate a capability clearly and with claims it can keep, without relying on a generation-specific trick and without the heavy defensive code a production system might carry.